**`session_id` on Claude Desktop's failed-check events**

`session_id` is Claude Desktop's ID for a session. It appears on both OpenTelemetry events that report failed checks in SSH remote sessions: `desktop_ssh_sandbox_check_failed` and `desktop_ssh_policy_check_failed`. Because one session can send an event more than once, count distinct `session_id` values and not raw events. Neither event names the host. To learn which machine was involved, ask the user that the event's user attribution attributes identify.